`$client->messages->create()` sends a Messages API request from the PHP SDK. For Claude in Amazon Bedrock on the `bedrock-mantle` endpoint, `$client` is a `MantleClient` constructed with the `awsRegion` named argument. The call takes `model`, `maxTokens` and `messages`. Afterward, `array_find` locates the first block in `$message->content` whose `type` is `'text'`. This example asks Claude Opus 5.5:

```php
use Anthropic\Bedrock\MantleClient;

$client = new MantleClient(awsRegion: 'us-east-1');

$message = $client->messages->create(
    model: 'anthropic.claude-opus-5-5',
    maxTokens: 1024,
    messages: [
        ['role' => 'user', 'content' => 'Hello, Claude'],
    ],
);

echo array_find($message->content, fn ($block) => $block->type === 'text')->text;
```